Priya is starting a new Model Context Protocol (MCP) server for her team's inventory system. Reading the 2026-07-28 specification revision, she finds several features that are fully described but carry a warning label, and she cannot tell whether building on them is safe.

The label is the Deprecated state. In revision 2026-07-28, features in that state remained part of the specification, which explains why she can still read about them, but they were scheduled for removal under the feature lifecycle and deprecation policy. New implementations should not adopt them, so a fresh server like Priya's should leave them out.

To avoid hunting through every page for warnings, she can check the deprecated features registry. It tracks every MCP feature currently in the Deprecated state, giving her one list to compare against her design before she writes code.